**If I kick off an evaluation from Claude using MCPJam, it doesn't use up anything on the MCPJam side, does it?**

It does. Evaluation runs launched through the MCPJam connector for Claude consume either your organization's MCPJam credits or the provider keys that have been configured. Starting a run from a Claude conversation does not exempt it from that consumption. The credits in question belong to the organization, so a run that you ask Claude to launch draws on a resource held at the organization level. It is worth knowing which of the two, credits or provider keys, your organization relies on before you have Claude launch runs against your MCP servers.